The data engineering team at a media company asks its Claude Enterprise admin for a different starting model from the one the rest of the staff uses. The team's members have their role set to "Custom," which is what lets a custom role affect them.

A custom role default model does the job:

1. Click the role to edit, or create a new role.
2. Select the Models tab and, under Default model, select a model.
3. Click "Save role."

A role stays on "Organization default" until someone chooses a specific model for it. The admin can select only models that the role has access to, so an unavailable option points to the role's model access. Once saved, the role's default model takes precedence over the organization default for members assigned to that role.